# Decision guide: which file should hold a Claude Code sandbox setting?

Claude Code's Bash sandboxing lets the operating system limit the folders that Claude's shell commands can write to and the hosts they can contact. Its settings go in one of two files, and the file you pick determines whether a setting reaches all your projects or only one.

| You want the setting to apply | File |
| :- | :- |
| Across projects | `~/.claude/settings.json` |
| To one project | `.claude/settings.local.json` |

**Choose `~/.claude/settings.json`** for something you want everywhere, such as a host that all your projects connect to.

**Choose `.claude/settings.local.json`** for something that only one repository needs. Two cautions come with this file.

First, Claude Code can ignore entries in it. That can happen, for example, when managed settings set `allowManagedDomainsOnly` to `true`, or when they set `allowUnsandboxedCommands` to `false`. If a project-level entry appears to do nothing, find out whether managed settings contain either value.

Second, background sessions read their settings from the folder they run in. Before relying on a project-level sandbox entry in a background session, confirm which folder that session uses, because that folder's settings are the ones it loads.

Whichever file you select, plan to edit it yourself outside Claude Code. A sandboxed command's writes to `.claude` settings files and to most of `~/.claude` can fail, even inside your working directories.